**Agent with neither write nor bash: can it still leave me a report?**

*I turned off both tools to keep my Claude Managed Agents agent locked down. I assumed the outputs folder was special and worked regardless.*

The folder is special only in what happens after a file lands in it: the Files API captures whatever is written to `/mnt/session/outputs/` so that you can list and download it. Creating the file is still the agent's job, and that takes a tool. Either the `write` tool or the `bash` tool must be enabled for the agent to create output files.

You don't need both. If you would rather keep the shell off, enable `write` alone. An agent that already has `bash` meets the requirement without `write`.